An application built on the TypeScript Agent SDK can log which tool was denied permission, with what input and for what reason, from a hook callback on the `PermissionDenied` event. The callback's input type is `PermissionDeniedHookInput`, which provides `tool_name`, `tool_input`, `tool_use_id` and the string `reason`. Tools supplied by an MCP server can be told apart by `mcp_server`, a `McpServerProvenance` value that is present only for such tools and needs Agent SDK v0.3.274 or later.

```typescript
function logDenial(input: HookInput) {
  if (input.hook_event_name !== "PermissionDenied") return;
  console.log(input.tool_name, input.tool_use_id, input.reason);
  if (input.mcp_server) console.log("MCP tool", input.mcp_server);
}
```